The owner of a bicycle repair shop wants Claude, through the Messages API, to be able to ask his stock system whether a part is on the shelf. He has to declare that lookup so the model can call it.

He writes a custom `Tool` object. Its `name` is how the model calls the tool and how it appears in `tool_use` blocks. The name runs 1 to 128 characters and matches `^[a-zA-Z0-9_-]{1,128}$`, so "check stock" with a space does not fit. The `type` field is optional and is `"custom"` or null. The `input_schema` is a JSON schema with `type: "object"` and optional `properties` and `required`. It defines the shape of the `input` that the tool accepts and that the model will produce.

```json
{
  "type": "custom",
  "name": "check_stock",
  "input_schema": {
    "type": "object",
    "properties": {"part": {"type": "string"}},
    "required": ["part"]
  }
}
```